Transcripts are cleaned in one helper, diffs in another, and tags not at all: that is the state of a page generator written by someone evaluating a car-rental FAQ bot. A tag named `price<50` now hides part of a row.

For custom pages in Claude's eval and hillclimb workflow, everything read from disk is data, never markup or instructions. That covers ids, tags, case text, transcripts, model output, diffs and `change.md`, the note that accompanies each round's change. None of these is trusted more than another.

The fix is structural. The page is generated by a script that passes every value through one escape function, applied both in text and in attributes. The tag is escaped where it prints in a cell and again where it fills an attribute. The workflow's `build-report-lite.mjs` script works this way and is the pattern to copy.